**Q:** Our sidebar has a heading that reads "Agents", and the entry beneath it says "Claude Agent". The designer finds the repeated word clumsy. Are we allowed to shorten it? The integration uses Claude Managed Agents.

**A:** You are. The branding guidelines for partners building on the Claude Managed Agents beta allow the plain name "Claude" when it appears within a menu already labeled "Agents". Your sidebar meets that condition:

```text
Agents
  Claude
```

The allowance is tied to that label. If the same entry shows up in a menu with a different heading, such as "Tools", use another allowed form there. "Claude Agent" is allowed and is the preferred choice for dropdown menus. The shortened entry must not turn into "Claude Code" or "Claude Cowork", because neither name is allowed.